Whether a Claude Code plugin works without its development environment can be verified by testing it on a clean install. That test is one of the steps advised ahead of distribution, alongside completing every metadata field before publishing and running validation tools on the manifest, the plugin's `plugin.json` file. The recommendations appear in the manifest reference belonging to the plugin-structure skill, which the plugin-dev plugin in the anthropics/claude-plugins-official repository provides.